**Q: My skill's frontmatter lists `allowed-tools`, and that works when it sits on disk. Once I serve it from my MCP server, hosts will grant those tools too, won't they?**

Not automatically. For a filesystem skill, the Agent Skills `allowed-tools` field declares which tools are available while the skill runs. SEP-2640, the MCP Skills Extension (created 2026-04-23, Final), says hosts MUST NOT honor frontmatter fields that widen the model's tool or filesystem permissions when a skill arrives over MCP. So `allowed-tools` MUST be ignored for MCP-origin skills unless the user has explicitly approved that grant for that particular skill. A remote server that fills in the field is asking for elevated access on the host, not describing its own environment.